The auto option is one of the choices in Claude Code's theme picker, reached with `/theme` or through `/config`. Selecting it makes Claude Code detect whether the terminal's background is light or dark. As a result, the Claude Code theme follows changes in the operating system's appearance, with one condition: it does so whenever the terminal itself follows those changes, because the terminal background is what gets detected.